A handler that waits for a resolved event before clearing its own record of a ban could wait forever if the Claude API user profile gets deleted. Deletion closes the profile's open enforcement actions silently: the organization webhooks beta defines no `user_profile.enforcement_action_resolved` event for that case. When retrieval of the profile answers `404`, the profile was deleted. Keep in mind that Anthropic isn't sending user profile events at all, since their delivery isn't live.